Copying an `x-api-key` example that works elsewhere in the Claude Admin API, a developer at a laundromat-locator startup points it at the list of machine identities used by CI. It gets nowhere, even though the call changes nothing.

Those identities are service accounts in Workload Identity Federation (WIF). The WIF service-account, federation-issuer and federation-rule endpoints do not accept Admin API keys, for reads or for writes. They need an OAuth bearer token with the `org:admin` scope, which Anthropic grants only to users and service accounts with the admin role. An admin can get one with the latest `ant` CLI, in a shell kept for administration:

```bash
unset ANTHROPIC_API_KEY
ant auth login --profile admin --admin
export ANTHROPIC_AUTH_TOKEN=$(ant auth print-credentials \
  --profile admin --access-token)
```

While `ANTHROPIC_API_KEY` is set, the SDK and CLI use the key and not the token. The sign-in also makes `admin` the active profile, including for other shells.